**Q: Ran `modernize-assess`, it stopped and said the code is missing. Where does it look, and what's the fix?**

The `modernize-assess` command in Anthropic's code-modernization plugin for Claude Code looks in `legacy/$system`, where `$system` is the system name you passed. That path is often a symlink to where the code really lives, so the command tells Claude to run `readlink legacy/$system` and say in one line where it points before starting.

If `legacy/$system` does not exist, the command stops and says so, since nothing can run without the code. The fix is to give the plugin's `modernize` command the location of the code:

```
/code-modernization:modernize $system --source <path to the code>
```